**Q: What's the point of async tools in the Claude API?**

They stop one slow tool from stalling everything else. A tool call is a request from Claude to run something, such as a build or a test run, and some of those take a long time. With async tools, which Anthropic launched on December 9, 2026, waiting for one tool no longer holds up the rest of the task. Claude can keep working on other parts of the job while the build or test run finishes. At launch the feature worked on Claude Opus 4.8 and newer models.